**Q: Can a role in the MCP project be taken away from someone? On what grounds?**

Yes. The Model Context Protocol (MCP) project may revoke a role on two grounds: Code of Conduct violations or sustained non-participation. In either case the revocation follows appropriate review.

Removal is different from stepping down, which is voluntary. A role-holder may step down from any role for any reason by telling the working group lead, interest group facilitator, Maintainer or Core Maintainer they work with, handing over open work and moving to emeritus status. Some roles also name who removes them: Lead Maintainers remove Core Maintainers, and Core Maintainers may remove a Community Moderator for failing to uphold moderation standards or for Code of Conduct violations.